Rafael runs communications for a small theater and has never opened a terminal. A colleague showed him Anthropic's example task packages on GitHub, and he wants to know whether he can use them from his paid Claude.ai account.

The README of the anthropics/skills repository says the example skills "are all already available to paid plans in Claude.ai." Skills are folders of instructions, scripts and resources that Claude loads dynamically to improve performance on specialized tasks, and the examples cover creative, technical and enterprise work such as communications and branding. The condition in that statement is a paid plan, which Rafael has.

To use any skill from the repository, or to upload custom skills, he follows the instructions in the support article "Using skills in Claude" on support.claude.com. The same article applies if he later writes a skill for the theater's own announcements and wants to upload it.